**Q: `claude ultrareview` never asked me about billing when I ran it, yet it refused a whole-repo review when I had Claude run it for me. Bug?**

Both behaviors are intended. Running Claude Code's `claude ultrareview` subcommand yourself counts as consent to two things: the billing and terms prompt, and the whole-repository fallback, in which ultrareview (the research-preview cloud code review) covers every tracked file because no merge base exists. The run therefore doesn't pause to confirm either one. That consent comes from you running the command. When Claude runs the subcommand on your behalf, for example through the Bash tool, Claude Code refuses the whole-repository review.